Tomás maintains infrastructure as code (IaC) for a logistics company and lets Claude Code refactor his modules for long stretches. His concern is that a refactor might end with live resources torn down while he's away from the screen.

Auto mode in Claude Code suits this work. It's a permission mode in which a classifier model reviews actions rather than prompting him, and it blocks these commands by default:

```bash
terraform destroy
pulumi destroy
cdk destroy
terragrunt destroy
```

The block isn't limited to those commands: applying a plan that destroys resources is blocked as well. So are applying infrastructure changes to a protected IaC scope, and draining and removing cluster nodes. Protected IaC scopes depend on environment entries, which Tomás can narrow to concrete names. Local file operations in his working directory, such as editing the modules, are allowed by default.